**Q: I cloned the CopilotKit finance assistant demo from claude-quickstarts and the README says I can just ask Claude Code to set it up. What will it actually do? Hand me a list of commands?**

It is meant to do more than list commands. The demo, at `managed-agents/copilot-kit-ag-ui` in the anthropics/claude-quickstarts repository, includes a CLAUDE.md project file that Claude Code reads. For a user who asks to be walked through setup, that file instructs Claude Code to proceed step by step, run the commands on the user's behalf where it can, and check each result before moving to the next step. From the demo's directory, you start the walkthrough with:

```sh
claude "walk me through setting up this demo"
```

The app itself is a chat in which a Claude Managed Agent serves as a personal finance assistant and CopilotKit renders the interface.